Create, list, get and delete are the four verbs of the Skills API on Claude Platform, and each applies to skills and to skill versions alike. A collection path takes `POST` to create and `GET` to list. A single-item path takes `GET` to fetch and `DELETE` to remove.

```
/v1/skills                            POST, GET
/v1/skills/{id}                       GET, DELETE
/v1/skills/{id}/versions              POST, GET
/v1/skills/{id}/versions/{version}    GET, DELETE
```